Late on a Friday, an on-call engineer at a ticketing startup hears that file uploads are failing and that one search page takes far too long to load. He also can't remember how a certain Neon feature is supposed to behave.

All three problems can be approached from Claude once the Neon connector is added. For debugging, the connector queries logs from Serverless Functions and Object Storage, which gives him a place to look for the upload failure. It can tune slow queries, which addresses the sluggish page. And it searches the Neon docs, so his question about the feature doesn't need a separate browser tab. He makes each request as a natural language command. Related tools on the listing include list_log_fields, complete_query_tuning and list_docs_resources. Actions should always be reviewed and authorized before execution.